# Design note: three group structures that MCP governance turned down

SEP-1302, created 2025-08-05 and now Final, formally defined two kinds of group in Model Context Protocol (MCP) governance. Interest Groups (IGs) define problems through discussion, and Working Groups (WGs) produce deliverables such as SEPs or community-owned implementations. The SEP is a historical record of the accepted design, so later changes are not reflected in it. Three alternatives were weighed and rejected.

**One group type only.** Both the Community Working Groups (CWG) Discord and the Steering group had regularly struggled over whether a given group really counted as a working group and how maintainership would function in it. SEP-1302 therefore kept two concepts. An IG was made explicitly discussion-oriented, with maintainer involvement optional, which gave those conversations a home without the formal expectation of deliverables that comes with a well-defined WG.

**A required parent group.** Making every WG be owned or spawned by a "sponsor" IG would have shown the community a clearer progression of ideas. The requirement was dropped so that no new layer of governance was added and so that the design matched how the less formal groups already operated.

**Open creation for anyone.** A free-for-all process would have been very community-driven, but overlapping groups would quickly have fragmented conversation and collaboration to an untenable level. SEP-1302 held that a centralized point of discernment was needed.

The concern about clear boundaries between groups also shaped the creation templates, which gained questions such as "flag potential overlap with other IG's". Community moderators and maintainers could then decide centrally what the right layers of abstraction were.